**We found memory entries changed well after we paused the agent. How is that possible on self-hosted Claude Managed Agents?**

A pause doesn't immediately end a worker's ability to write to memory stores. The worker's token can keep writing for up to an hour, even once the agent's `status.type` reads `paused`. That status covers only what the server has recorded about the agent's own sessions, and some work can continue beyond it.

Two actions are needed. Carry out all the steps for stopping the sandbox, without skipping any. Then audit the memory changes to see what was written, paying attention to the hour after the pause.